A contractor building a cost report for a garden center chain can't find the ID of one classic claude.ai project. Her role can't view spend by project, and neither the Claude Enterprise Analytics API nor the Compliance API is turned on, so the CSV export and both API listings are closed to her.

The project can be tagged anyway. When a classic project's ID isn't available for the project tag endpoints, someone who can edit the project can tag it in claude.ai. She sends the tag name to the merchandising manager, who can edit that project, and he adds it there.

Her script keeps handling the projects whose IDs she has. Project tags are a beta feature, with the header `ce-project-tags-2026-10-09`.